Two limits apply to an Admin API key in Anthropic's beta Terraform provider (`anthropics/anthropic`) on the Claude API. First, among the main organization resource types it reaches only `anthropic_workspace`, `anthropic_workspace_member` and `anthropic_external_key`, leaving out the service account and federation types. Second, a `provider "anthropic"` block that authenticates with it can't set `workspace_id`. The allowance from provider 0.2.0 for unscoped API keys to name a workspace doesn't extend to Admin API keys.